**`"ask"` in `toolPolicy` for built-in tools**

Setting a tool to `"ask"` in the `toolPolicy` of a built-in (bundled) MCP server entry makes Claude Desktop on third-party (3P) deployments ask the user before every call to that tool. The setting holds in Auto mode as well, where, from Claude Desktop 19.39161.1, a safety classifier would otherwise decide on write-tool calls in a task without a prompt. Administrators who want prompts kept in Auto mode should put `"ask"` in place before devices update.